Which team consumed this usage, where are budgets and rate limits enforced, and is there a record of each model request? An organization running Claude Code can answer all three questions at one point in the request path. Attribution goes to a developer or a team and doesn't depend on the provider that served the request, limits are applied centrally, and every model request is logged for compliance. The component that does this is an LLM gateway, through its usage tracking, cost controls, and audit logging.